Explicit permission to question and kill old processes, a team structure kept as flat as possible, and relentless use of the team's own product were the three rules mandated for everyone as new norms rolled out. Using the product, known as dogfooding, covered both Claude Code and Claude Cowork and applied to cross-functional partners too. Fiona Fung presented these at Code w/ Claude SF 2026 as the non-negotiable Claude Code core team principles.